`remoteFileDownloads` is a beta Claude Desktop key for file downloads from SSH hosts and WSL in Code, with values `all`, `limited` and `none`. From v6.6395.0 (2026-11-17), leaving it unset allowed all but blocked file types. It stayed `limited` under device policy for the app, a configuration server, the Admin Console or managed Claude Code settings. A script-installed file did not keep it `limited`, so the value had to be set in that file:

```json
{
  "codeSurface": {
    "remoteFileDownloads": "limited"
  }
}
```